**Worked example: an estate brief when the CRM does not answer**

Suppose an advisor runs the `estate-and-tax-brief` skill from Anthropic's Claude for Financial Advisors plugin. The custodian returns account titling and the estate platform returns the plan, but one estate document is absent and the CRM never responds. Here is what the skill's instructions call for.

**In the file.** The brief is still written, in markdown, which is the first-pass deliverable. Claude may not invent what happened in the prior meeting or whether the absent document is signed. The same ban covers the plan's contents, an account's actual titling or beneficiary, and what a prior year's return reported. Gaps are marked in the form "— pending [connector/documents]," never filled with a guess.

**In the go-deeper directions.** Two candidates drop out. The document that the estate platform never returned is not offered. The Step 8 CRM follow-up tasks are not offered either, because they belong on the menu only where a CRM was actually reached; the skill does not want them proposed and later withdrawn. Since this run did reach some sources, two directions is the floor, drawn from material the brief really holds. The list is shortened, not padded. Had there been nothing to go deeper into, Claude would offer the manual fallback alone and stop.

**In the remaining questions.** Claude asks for a manual summary of the last meeting and for the missing document. It also asks whether the advisor wants a .docx or .pdf version, and builds neither until asked, as both are materially slower. Requesting the recap while omitting the format question is named as a miss that advisors will not notice, since they do not know the question was owed.